An agent that audits a company's software licenses queries dozens of systems and lets the API clear stale query output so the conversation stays manageable. On Claude Sonnet 5.5 it got a heads-up before anything disappeared, which was its chance to record seat counts. On Claude Sonnet 5.6 the final report has gaps for the systems checked earliest.

The clearing comes from context editing, a beta feature that can remove old tool results from a conversation. The two models differ in one respect: Claude Sonnet 5.5 gets a warning first, and Claude Sonnet 5.6 doesn't. The API returns no error for this, so missing data may be the only symptom.

When migrating an agent that uses context editing to Claude Sonnet 5.6, check that it saves the results it needs in time, without depending on a warning to prompt it.